The `config_file` input of Agent Approval Check (a GitHub Action in anthropics/claude-code-action) is a path to an agent-identities YAML file that replaces the inline inputs. It is empty by default. When it is set, the workflow must check out the base branch to read the file, which is the default behaviour of `actions/checkout` under `pull_request_target`. The workflow must never check out the PR head ref, because that would let the PR author control the config and bypass the check.